**Replacing a possibly expired certificate after a tunnel backup restore**

A `data/` backup restored for a Docker Compose MCP tunnel in Claude Enterprise may contain an expired server certificate. Two questions, asked in order, decide the fix. Do you supply your own server certificate? If so, copy in the current one. Otherwise, is this an added host? Then take a copy of the first host's certificate. The remaining case is the first host, where the `renew-cert` command is run in the deployment directory as `docker compose run --rm -T setup renew-cert --output=dir:/data --renew-before=720h`.